**Where the actual rate-limit numbers are**

The configured number for a limiter such as `input_tokens_per_minute_cache_aware` or `requests_per_minute` is reported as a pair: the limiter's kind in `type` and its figure in `value`. The Claude API collects these pairs per rate-limit group, meaning a model family or an API-surface category. In the response of `GET /v1/organizations/rate_limits`, look for them in each entry's `limits` array.